Delete project has a size-related refusal. Given a project in claude.ai's new projects experience that has more than 5,000 sessions, the Compliance API endpoint can return 409 Conflict and delete nothing. The refusal is possible above that count, not certain. It uses the same status that the endpoint returns when an individual session blocks the delete. The endpoint is open only to Claude Enterprise organizations.